Connecting healthcare systems so that medical data is interoperable is a task where both speed and error rate matter. For developers doing this work in Claude Code, there is an agent skill built for exactly that goal: faster connections between healthcare systems, fewer mistakes, and better interoperability of medical data. Its name is the FHIR Developer agent skill, and it is built around the HL7 FHIR R4 data exchange standard.